`items.schedule.cron.expression`, in the Anthropic Terraform provider's `anthropic_beta_deployments` data source, is a read-only string holding a 5-field POSIX cron expression. The fields, in order, are minute, hour, day-of-month, month and day-of-week. This example means weekdays at 9am:

```
0 9 * * 1-5
```

Day-of-week accepts 0-7, and both 0 and 7 mean Sunday.